The Video Generator plugin from MegaScenes, listed in the Claude marketplace, includes two components. The first is named "Video Generator Megascenesapp" and connects to megascenes.com. The second is named "motion-title-cards" and is meant for cases where a person wants animated text cards delivered as a finished MP4 video file.